**Amazon Bedrock or disabled telemetry, and a missing `AGENTS.md`**

A Claude Code session on Amazon Bedrock, or one with telemetry turned off, may ignore a repository's instruction file simply because the release is too old. Sessions such as these were unable to load `AGENTS.md` in versions earlier than v2.1.281, and moving to v2.1.281 or newer is the fix. A lower threshold applies to everyone: reading `AGENTS.md` at all takes at least v2.1.277. The command that shows which version you have is `claude --version`.